Scheduled deployments run a Claude Managed Agents (beta) agent on a recurring cron schedule. The feature covers deployments, deployment runs, pause and auto-pause, and deployment budgets for capping spend. In the SDK, the related calls are under `client.beta.deployments.*` and `client.beta.deployment_runs.*`, and the `managed-agents-2026-04-01` beta header is added to them automatically.